**Two pagination styles in one API**

A pagination loop written for the Claude Compliance API's Activity Feed moves through results with `before_id`/`after_id` cursors, and that logic does not carry over to organization or user listings. A directory response ends like this:

```json
{
  "has_more": true,
  "next_page": "page_8aW5kZXgicG9zaXRpb25fdG9rZW5fOTE0"
}
```

Because `has_more` is `true`, more records remain. Copy the `next_page` token exactly, without altering it, into the `page` query parameter of the following request.